**Q: AI Fluency for Builders final quiz: how long, how many questions?**

The final quiz of AI Fluency for Builders, a course on Claude Academy, has 8 questions. Claude Academy lists it as taking 6 minutes, so it fits in a short break. Those 8 questions go back over the course material: the 4D Framework and the builder's toolkit, writing product requirements and acceptance tests with AI, and how to evaluate AI output. You need a score of 80% or higher to pass.